The few-shot examples in Anthropic's ticket routing prompt for Claude are sample tickets, each shown with the output expected for it. They illustrate how the response should be formatted, which improves accuracy and consistency. The first one looks like this:

```text
<request>Hello! I had high-speed fiber internet installed on Saturday and my installer, Kevin, was absolutely fantastic! Where can I send my positive review? Thanks for your help!</request>

<summary>The user seeks information in order to leave positive feedback.</summary>
<intent>Support, Feedback, Complaint</intent>
```